How a Claude Console organization's data is protected can be altered through the Admin API, and such requests are sensitive actions that by default accept only an access token with the `org:admin` scope. External keys fall under this rule at each step. Creating one uses `POST /v1/organizations/external_keys`, changing one uses `POST /v1/organizations/external_keys/{external_key_id}`, and setting one on a workspace means sending `POST /v1/organizations/workspaces` or `POST /v1/organizations/workspaces/{workspace_id}` with `external_key_id`.